Chatbots and Team Chat integrations work with only one kind of Zoom app, so the choice made at creation time matters. Server-to-Server OAuth is the wrong pick, since it lacks support for Team Chat/Chatbot features; the setup guide in the Zoom plugin's team-chat skill (Anthropic's knowledge-work-plugins repository) flags this as critical. After clicking Develop and then Build App in the Zoom App Marketplace (marketplace.zoom.us), the developer should select General App (OAuth).